Anyone mapping Anthropic's reach inside a customer-owned storage bucket on Amazon S3 (Enterprise Frontier Safeguards, beta) should count some prefixes twice. For the `verify`, `media-erasure`, `maintenance`, `read` and `ingest` IAM roles, whatever is granted on a prefix like `slab/` is granted on a nested copy of that path as well, and the bucket policy and lifecycle rules follow it there. The nested copies sit under `safeguards-data/`, as in `safeguards-data/slab/`.